`text_editor_20250728` is the text editor tool version for Messages API code going from Claude Haiku 3.5 or Claude Haiku 3 to Claude Haiku 5.5. Two related tool changes apply to the same starting models. Code that uses `code_execution_20250522` moves to `code_execution_20250825` or a later version. Code that matches tool call string parameters exactly has to allow for trailing newlines.